The backend of a property-management product has grown over two years. A chat widget answers tenants, an agent loop triages repair tickets, and a batch job summarizes inspections. The developer asks for the Claude API spend to be reduced and wonders how much code will be examined.

In the `/claude-api cost-optimize` workflow, the wording of the request decides the scope. A request that names files or directories, such as "look at the `tickets/` folder", makes those paths the scope. A request that names none covers every place the project calls the Claude API, including request builders, agent loops and batch jobs.

To review only repair triage, the developer names that directory. To find where the money goes across the product, the developer names nothing, and the chat, triage and inspection code are all included. The chosen scope is stated at the top of the report.